The `model` parameter on Managed Agents (beta) agent create takes either a string or an object. A bare string such as `model="claude-opus-5-6"` runs at `standard` speed. The full config object holds the model in `id` and also accepts `speed`, `effort`, and `inference_geo`. Two examples of the object form follow, the first for Claude Opus 5.5.

```
{id: "claude-opus-5-5", speed: "fast"}
{id: "claude-opus-5-6", effort: "high"}
```